For a member to see an organization's Security posture page in claude.ai, Security posture must be available to that organization and the member must hold a role there that grants access. Lacking such a role, the member cannot see the page. Where the role is held matters just as much as which role it is, because even an **Owner** role does not count if it is held in the parent organization rather than in the organization itself.